Amara is a data engineer who has read several explanations of the Model Context Protocol (MCP) and still cannot picture how the two halves talk to each other. She learns best by building something small that she can run in a terminal.

The MCP project in the Claude Academy course "Claude with Amazon Bedrock" suits her. Learners build a CLI-based chatbot, meaning a command-line interface, that lets users chat with a set of documents. Its purpose is to show how MCP clients and servers work together and to give practical experience with both sides of the MCP architecture.

The chatbot includes document reading and editing capabilities for Claude, document mentions with `@doc_name`, commands with `/command_name`, and a collection of fake documents held in memory. Building both sides is a teaching choice; real-world projects typically implement only a client or only a server.